**`references/scheduler.md` in the Zoom plugin**

`references/scheduler.md` is a reference file in the rest-api skill of the Zoom plugin, a partner-built Claude plugin in the GitHub repository anthropics/knowledge-work-plugins. The file describes itself as the "authoritative endpoint inventory" for the Zoom Scheduler API. It states that it mirrors the official Zoom API Hub OpenAPI document for the Scheduler product area, and that its endpoint methods and paths are generated from the `paths` object of that document.